A genealogy chat app helps families read old court and military records. Its developer calls Claude through an SDK and has found that the API can't retry refused requests for the model and platform she uses. She has also tested the alternatives and wants to name the backups herself, and she doesn't want a long chat to bounce between models.

Client-side fallback, in beta on the Messages API, matches each point. It runs inside the Claude SDK, so it works where no API-side retry exists. The developer supplies the list of fallback models. A state object created for each conversation remembers which model took over, so that the chat stays with the one that answered.

Had server-side fallback been available to her, it would be the recommended choice, since it takes one request instead of two.